compare-contract-versions is a skill included in Propper, the Claude marketplace plugin for creating, sending and tracking agreements for e-signature. Given two versions of the same agreement, it compares them and reports exactly what changed. The report includes clauses that were added, removed or reworded; altered amounts, dates and party names; and sections that were renumbered.